**Cheapest way to find which conversations invalidate their thinking blocks?**

Replay your captured requests against the Claude API's token-counting endpoint, `/v1/messages/count_tokens`, in `error` mode. That endpoint costs nothing and samples nothing, yet it runs the preserved-thinking check, which verifies that the system prompt, tools and messages before each replayed thinking block are unchanged. The check applies on models such as Claude Fable 5.1 and Claude Haiku 5.5.

`error` mode means `thinking.block_binding.prefix_mismatch_behavior` is "error", so a mismatch returns a 400, and those 400s mark the breaks. Run this pass before paying for a `/v1/messages` replay. The replay script `drop_block_probe.py` has flags for it:

```text
python3 drop_block_probe.py captures/ --yes --count-tokens --mode error
```